`anthropic.ModelClaude*` names a family of typed model constants in the Claude API Go SDK, and it makes a poor menu for model selection. The constants lag model launches, so a given SDK release may include them only for previous-generation models. That a model has a constant is no reason to pick it. The model should be chosen on its merits and then passed by its plain string id, as with Claude Opus 5.6:

```go
Model: "claude-opus-5-6",
```